Ngozi builds ordering software for a catering firm. Her Claude agent can place supplier orders through a tool that she wrote, and the head chef wants to say yes or no first. Ngozi needs the exact order of messages for a call that awaits approval.

Her agent is an `anthropic_beta_bedrock_agent` resource in the Anthropic Terraform provider, a Managed Agents agent on Amazon Bedrock, and the tool is a `tools.custom` entry. The server's permission decision arrives in `evaluated_permission` on the `agent.custom_tool_use` event.

When the decision is ask, the client first answers with `user.tool_confirmation`, naming the event id. If the client allowed the call, it then runs the tool and sends `user.custom_tool_result` for the same id. Ngozi's program keeps that id while the chef decides, sends the confirmation, and places the order only after a yes.